**The Workers scaffold is separate from the Express scaffold**

The Cloudflare Workers scaffold in Anthropic's `build-mcp-server` skill (mcp-server-dev plugin) is a Workers-native starting project for an MCP (Model Context Protocol) server. It is not a place to deploy the skill's Express scaffold, which is described in `remote-http-scaffold.md`, because the two use different runtimes. The skill presents this as a trade-off: "If you need portability across hosts, stick with Express. If you just want it live, start here."